**Getting an action URL for a user profile in Go**

An action URL for a user profile comes from a POST to /v1/user_profiles/{user_profile_id}/action_urls, and in Go the result is an `*anthropic.UserProfileActionURL`. Creation is the single operation that the Anthropic Go SDK (anthropic-sdk-go) offers on its `ActionURLs` group, so there is no Get, List or Delete there. The caller supplies the profile's ID and `anthropic.UserProfileActionURLNewParams` to `client.UserProfiles.ActionURLs.New`.

```go
// Signature
client.UserProfiles.ActionURLs.New(ctx context.Context, userProfileID string, params anthropic.UserProfileActionURLNewParams) (*anthropic.UserProfileActionURL, error)
```